**Just confirming: Vasara can't file or change anything on my behalf, correct? And do I have to pay for it?**

Correct on the first point. The Vasara plugin for Claude, which searches Lithuanian and EU case law and legislation, is read-only. Its marketplace listing states that it "doesn't create, edit, or submit anything," so Claude can use it to find and read legal material but not to submit a document or alter one.

As for cost, using the plugin requires a Vasara account, but that account doesn't have to be a paid one. Either a free or a paid Vasara account meets the requirement.